A hosting provider's support agent opens a customer panel with a live server console embedded in it. The surrounding menus show up in page reads, but the console itself yields no buttons or text to point at.

Remote-desktop surfaces are one case where the browser use tool (`browser_toolset_20260801`) on the Claude API falls back from element references to coordinates. The accessibility tree often has no useful node for them. The same holds for canvas-rendered interfaces, embedded video, heavily virtualized lists and elements inside cross-origin iframes.

There Claude, running as `claude-opus-5-6`, works from `screenshot` and `zoom` and clicks by viewport pixel:

```json
{ "target": { "type": "coordinate", "x": 820, "y": 455 } }
```

The application's executor resolves which frame that point lands in. A task that needs a whole desktop rather than a webpage fits the computer use tool.